Sending volume, email and provider metrics each have matching tools that an AI agent can call on OneSignal's customer engagement platform. Volume is the subject of `check_send_volume`, and warm-up schedules of `get_active_warm_up_schedules`. Email is named in `get_email_domains` and `get_email_reputation`. Provider metrics come in two tools, `get_provider_metrics` and `get_provider_metrics_timeseries`. The Claude marketplace lists all six among the tools of the OneSignal MCP server, where MCP means Model Context Protocol.